Both finish-the-task blocks recommended for Claude Fable 5.1 system prompts go after steps that are announced but never run. The autonomy block tells the model to inspect its last paragraph before ending a turn and to perform any plan, next steps, or promise found there ("I'll…", "let me know when…") using tool calls. The "Delivering work" block calls a decided step "something to run, not to announce". A long context or session does not justify stopping; only a completed task or a need for input that only the user can provide does.